**New here. What does `admin_connector_request_resolved` tell me, and is `resolved_count` a count of connectors?**

It counts people: `resolved_count` is the number of waiting members whom the decision answered. The Activity Feed records this activity for decisions on connector requests (the Connectors API is in beta for Claude Enterprise and unavailable with HIPAA readiness enabled). Its `decision` is `approved` when an Enterprise Admin API key approves a request, and `dismissed` when a key or an owner denies one. Two cautions apply. An owner's approval in claude.ai normally records only `mcp_server_created`. Block changes also use this activity: setting a block records `dismissed`, and removing one on its own records `approved` with a count of `0`.